A Claude Platform workspace, the unit that separates projects, environments or teams in an organization, holds several kinds of resource that only requests running in it can access. These include files made with the Files API, Message Batches made with the Batch API, and Skills made with the Skills API. Prompt caches are kept separate per workspace too, on the Claude API and on some cloud platforms.